**Getting back to an artifact someone invited you to**

Suppose a person shared a Claude artifact with you last week through an email invitation (beta), you accepted it, and now you want to read it again. There are two ways to reach it. You can find the email from Claude and follow its link a second time, or you can bookmark the artifact while it's open and use that bookmark afterward. Keeping the invitation email or saving a bookmark is what makes the artifact easy to reopen.